Wen manages CI for four product teams, and each pays for Claude differently. She needs to know which credential each team's workflow takes for the Claude Code GitHub Action, `anthropics/claude-code-action@v1`.

The first team calls the Claude API with a key, so it sets the `anthropic_api_key` input:

```yaml
anthropic_api_key: ${{ secrets.ANTHROPIC_API_KEY }}
```

That input is required when the run calls the Claude API, with two exceptions. The second team authenticates with `claude_code_oauth_token`, which comes from a Claude subscription. The third uses workload identity federation, set up through a Claude Console service account, so no secret is stored.

The fourth team runs on a cloud provider. The inputs `use_bedrock`, `use_vertex` and `use_foundry` route the run through Amazon Bedrock, Google Cloud's Agent Platform or Microsoft Foundry instead of the Claude API. These runs sign in with the cloud account and don't use `anthropic_api_key`.